A dozen internal tools at Rafael's company start runs from one shared support agent. For a single run, he wants the model requests served from a different region, and his plan is to edit the shared agent, start the run, and change it back. Claude Managed Agents makes the edit unnecessary. Using `agent_with_overrides` on `sessions.create` (`client.beta.sessions.create` in the Python SDK) moves one session to another inference geography and leaves the shared agent unedited.

Inference geography is the `inference_geo` setting, which determines where model requests are served, and its accepted values are `"global"` and `"us"`. The destination must be an allowed one: the workspace's `allowed_inference_geos` bounds the choice. If the shared agent is pinned to `"global"` and the workspace allows both values, Rafael can move his one session to `"us"` while the other tools keep using the agent as defined.